Which scopes does an Enterprise Admin API key need to switch a Claude Enterprise member between roles? That depends on the target role. Setting someone to `user` (a standard member) takes `write:members` alone. Setting someone to `managed`, where permissions are granted by custom roles on the member's groups, takes both `write:members` and `write:rbac_groups`. These are the only two roles the Claude Admin API can assign, and the change is made with `POST /v1/organizations/users/{user_id}`. This Python SDK call makes someone a standard member:

```python
import anthropic

client = anthropic.Anthropic()

client.organization.users.update("user_01AbCdEfGhIjKlMnOpQrSt", role="user")
```